Clear priorities, technical context, resolved blockers and decisions that affect their work are what engineers want from a status update, according to Anthropic's stakeholder-update skill. To deliver that, the skill in the Product Management plugin supplies a template under five headings:

```
Shipped:
- [Feature/fix] — [Link to PR/ticket]. [Impact if notable].

In progress:
- [Item] — [Owner]. [Expected completion]. [Blockers if any].

Decisions:
- [Decision made]: [Rationale]. [Link to ADR if exists].
- [Decision needed]: [Context]. [Options]. [Recommendation].

Priority changes:
- [What changed and why]

Coming up:
- [Next items] — [Context on why these are next]
```